**Claude in Chrome and Claude Desktop working together**

Claude in Chrome is a browser extension that lets Claude read, click, and navigate websites for a user. When the same person also has the Claude Desktop app installed, the two connect: the person can start a task in the desktop app, and the app handles the browser work without the person switching windows.

Some tasks reach a sign-in page. 1Password for Claude is the integration that lets macOS users complete such tasks. 1Password fills the credential directly on the page, so Claude never sees the password or the one-time code. In a Team or Enterprise organization, this integration is off by default.

After the organization enables 1Password for Claude, eligible users see it surfaced in Claude Desktop. Enablement is only the organization's half of the setup. Each user also needs four things installed on a Mac:

- the 1Password desktop app
- the 1Password browser extension
- Claude Desktop
- Claude in Chrome

The Help Center article "Get started with 1Password for Claude" holds the setup details and requirements.

An organization that doesn't want members handing browser work from the desktop app to Chrome can turn the whole extension off. An admin signs in to Claude with an Owner account, opens Organization settings > Claude in Chrome (claude.ai/admin-settings/browser-extension), and toggles the extension off. This toggle applies to the entire organization.